# Design Note: What the Renderer Folders of Claude Desktop on 3P Contain

Three folders in the application-data directory of Claude Desktop on third-party (3P) serve the renderer side of the app: `IndexedDB/`, `Local Storage/`, and `Session Storage/`. Their basic job is UI state, meaning window layout, recent folders, and preferences. They also carry user content of four kinds, each described below.

**Drafts.** Messages that the user typed and didn't send are kept in these folders, and the files attached to those messages can be included.

**Unsaved Code edits.** Starting with Claude Desktop 19.28495.1, `Local Storage/` can retain the text of a file that the user changed in the **Code** tab without saving, which lets the change survive a quit. After 14 days the edit expires, and the app deletes it the next time it starts.

**Messages that never reached Claude.** When a message in the Claude tab fails to send, or Claude hasn't read it by the time the app quits, its text and file paths can be in `Local Storage/`. Version 20.3155.0 or later can put the message's pictures in `IndexedDB/`. Retention ends when the user sends or discards the message, or after about a week at most. Version 20.10192.0 or later can hold the message and pictures for up to 37 days, sometimes even after the task is deleted.

**MCP App data.** The MCP Apps of connectors can save data that ends up in `IndexedDB/` and `Local Storage/`. In version 20.10192.0 or later, the deletion of a conversation also removes what an MCP App saved for that conversation alone. Data that the MCP App shares between conversations can stay.